The conversation, a system prompt, a temperature, a token limit and model preferences are things a Model Context Protocol (MCP) server can specify when it asks a client for a generation. They map to `messages`, `systemPrompt`, `temperature`, `maxTokens` and `modelPreferences`. One entry of `messages` pairs a `role` with `content`:

```json
{"role": "user", "content": {"type": "text", "text": "What is the capital of France?"}}
```

All five fields go in the `params` of a `sampling/createMessage` request. That method belongs to Sampling, deprecated in protocol version `2026-07-28`.